**Pointing recurring work at files Claude can reach**

In each connected tool, Claude works through your account and has the same access you do. So when you borrow example wording that mentions metric-definitions.md in a Marketing folder in Google Drive, swap in a folder and file that Claude can actually open through your connectors, its links to your team's tools. This applies to the names you write into the prompt of a scheduled task, a job Claude repeats on a schedule.